# Which organization's settings a Code session asks for

The owner of the credential determines which settings a Code session requests when Claude Desktop on third-party (3P) uses the Claude API as its inference provider. It makes no difference whether the user authenticates through **Sign in with Claude Console**, a credential helper supplies an API key, or the API key sits in the configuration. In each case, the session in Code (the embedded Claude Code interface) asks Anthropic for that organization's server-managed settings.